Two colleagues at a commercial real estate agency read the same Claude-written digest of a lease and disagree. The broker finds it too detailed, while the in-house lawyer says that it skips clauses she needs. Their manager asks the developer for one number that settles who is right.

The Claude Cookbook guide "Summarization with Claude" (August 7, 2024) explains why such a number is hard to supply. Evaluating summarization quality is notoriously challenging: unlike many other natural language processing tasks, it often lacks clear-cut, objective metrics. The process can be highly subjective, since different readers value different aspects of a summary. The "best" summary can vary with the use case, the target audience and the desired level of detail. The developer should therefore settle who the digest is for and how much detail that reader wants, then judge the output against criteria for that task.